**Two orders, one refunded: a case that produces the wrong draft**

One customer can have two orders in different states, with one refunded and the other not. Choosing between them by date alone, through a simple "most recent" transaction lookup, breaks down in this situation and yields the wrong draft for the business owner. Anthropic's small-business plugin records the warning under the heading "Multiple PayPal transactions for the same customer" in the gotchas reference file for its ticket-deflector skill.